# Code review: follow-up request in a Claude API tool-use script (Python SDK)

The submitted code handles a `tool_use` block, which is Claude's request to run a tool, like this:

```python
tool_use = next(block for block in response.content if block.type == "tool_use")
result = run_tool(tool_use.name, tool_use.input)
followup = client.messages.create(
    model="claude-opus-5-6",
    max_tokens=1024,
    messages=[
        {"role": "user", "content": user_request},
        {"role": "user", "content": [{"type": "tool_result", "content": result}]},
    ],
)
```

**Only one tool call is anticipated.** Nothing happens if `followup` asks for another tool. Multi-step work is common, such as creating a calendar event, reading its confirmation and creating a further one. Please wrap this in an agentic loop that repeats while `stop_reason` is `"tool_use"`.

**History is rebuilt inline.** Define `messages` once and extend it each round. That way every request carries the full earlier conversation.

**The assistant turn and the tools are missing.** Each round adds the assistant message first and the user message with the result second. The next request also has to include `tools` again.

**The result block is incomplete.** It needs a `tool_use_id` equal to the `id` of the call it answers. Serialize the dict from `run_tool` with `json.dumps` before it goes into `content`.

Suggested loop body:

```python
tool_use = next(block for block in response.content if block.type == "tool_use")
result = run_tool(tool_use.name, tool_use.input)
messages.append({"role": "assistant", "content": response.content})
messages.append(
    {
        "role": "user",
        "content": [
            {
                "type": "tool_result",
                "tool_use_id": tool_use.id,
                "content": json.dumps(result),
            }
        ],
    }
)
response = client.messages.create(
    model="claude-opus-5-6",
    max_tokens=1024,
    tools=tools,
    tool_choice={"type": "auto", "disable_parallel_tool_use": True},
    messages=messages,
)
```

The `tool_choice` line is there because this body answers one call per response, and the first request should carry it as well.